# Design note: requiring an extra header in front of a Claude apps gateway

**Context.** Claude apps gateway is a self-hosted service that holds the upstream model credential and signs developers in through the corporate identity provider. We are considering a proxy in front of it that requires a short-lived token in an extra header. Our users reach the gateway from both Claude Code and Claude Desktop.

**Claude Code.** The mechanism is the `customHeadersHelper` settings key, which points to a script that prints the header. Token refresh comes from Claude Code rerunning that script. Every developer machine must run v2.1.341 or later.

**Where the token travels.** Four kinds of request carry the header: signing in, renewing the sign-in, fetching settings, and calling a model. The gateway's proxy is not always the only recipient. When a developer selects a cloud provider such as Amazon Bedrock, the header reaches that provider as well.

**Claude Desktop.** Desktop's tabs run on embedded Claude Code sessions whose model requests go through the gateway. Desktop hands each session a policy built from the configuration that the gateway serves at `/user/bootstrap`. That configuration contains the model allowlist, disabled tools, and egress allowlist derived from the matched policy's `cli` or `code` block, together with the `desktop` overlay.

**Constraint.** Although Desktop embeds Claude Code, sessions connected through `bootstrapUrl` send no `customHeadersHelper` header. A proxy that requires it would block them, so the Desktop users have to be accounted for before the requirement is enforced.